**Administering an organization from Java: which SDK release added what**

Breaking usage reports down by Claude Tag category and by user arrived on 2026-09-04 with Anthropic Java SDK 2.61.0. Paging through organization rate limit lists and working with organization compliance settings in the Admin API had arrived three days earlier, in 2.60.0 (2026-09-01). Before either, release 2.58.0 of 2026-08-26 had introduced support for the Organization API endpoints.